Mei built a Slack workflow that posts each new bug report to a channel, and Claude never responds to those posts.

Claude Tag treats anything posted by another app, integration, Slack workflow, or bot as channel context. It reads such a message but replies only if the text includes `@Claude`. Mei should add that mention to the workflow's message. A bot's `@Claude` at the channel's top level then gets a reply in a thread beneath it, except in two cases:

- The channel's **Respond automatically** setting is off.
- The channel is a Slack Connect channel, meaning one shared with another company. There Claude reads posts from apps, bots, and workflows as context without replying.

In either case a person's mention still reaches Claude, so Mei can tag it herself.